`amount`, in a row from the Claude API's beta List Effective Spend Limits endpoint (Claude Enterprise organizations only), is the member's effective limit for that row's `period`. It is a non-negative integer decimal string in the minor unit of `currency`, so for USD `"50000"` is 50,000 cents, or $500. A `null` value means that no limit applies for this one period. Periods resolve independently, so a different period may still cap the same member.